**Handling spaces in a Claude Code plugin hook's script path**

A plugin's path may contain spaces or special characters, which matters when a Claude Code hook runs a bundled Node script. Written as one string for a shell, the command needs escaped quotes around the path placeholder:

```json
{ "type": "command", "command": "node \"${CLAUDE_PLUGIN_ROOT}\"/scripts/format.js --fix" }
```

Moving the script path and flag into a list removes the need for those quotes, because the path is delivered as a single argument:

```json
{ "type": "command", "command": "node", "args": ["${CLAUDE_PLUGIN_ROOT}/scripts/format.js", "--fix"] }
```

The quoted version is shell form, and the version with `args` is exec form.